**Token from tenant A, profile header from tenant B**

*A bug in our multi-tenant router paired one customer's access token with a different customer's profile ID. What does the Claude API do with that mismatch?*

It rejects the request. In linked billing (beta), a request that authenticates with a customer's access token may name only that customer's user profile. Naming another profile returns a `400 invalid_request_error`, and the response has no error code to match on. Fix the router so that the profile it names belongs to the token's customer. You can also drop the `anthropic-user-profile-id` header on these calls, since a request with a customer's access token doesn't need it.